**HTTP 400 when archiving a service account**

An HTTP 400 response to `POST /v1/organizations/service_accounts/{service_account_id}/archive` in the Claude API is what you get when at least one non-archived federation rule still points at that service account. To proceed, either retarget each such rule to a different service account or archive the rules, and then retry. This check, which mirrors the one applied when archiving an issuer, is part of the beta Archive Service Account endpoint.